**Troubleshooting: the Proactive output style in Claude Code**

Proactive is a built-in output style, meaning a session-wide set of instructions for how Claude responds and works. It has Claude begin implementing the moment you send a task. These entries cover common surprises after switching to it.

**Permission prompts still appear.** This is expected. Choosing Proactive leaves your permission mode untouched, and the permission mode is what determines which tool calls run without asking you. Prompts show up exactly as they did before the switch.

**Claude paused to ask before deleting data.** The style's instructions tell Claude to check with you in the conversation before it deletes data or changes a shared or production system. That question comes from an instruction Claude follows. It isn't a permission prompt, and the two are separate mechanisms.

**Claude didn't produce a plan first.** In Proactive, Claude doesn't move into plan mode unless you ask for a plan. Ask for one when you want it.

**Claude assumed something wrong.** Proactive has Claude make reasonable assumptions on routine decisions instead of stopping to ask. The style suits people who want work to keep moving and are willing to correct course. Redirect Claude at any point.

**You need a particular command to be blocked every time.** Don't rely on the style for this. No output style guarantees that something always or never happens, since a style is only instructions. Blocking a command, like formatting after each edit, calls for a hook.